**Observable end conditions in Claude Tag**

An end condition in a Claude Tag task, the statement of when the work is done, must be observable by Claude. Claude Tag is Claude in Slack, and in a channel it works with that channel's connections, the tools an admin has linked. "Done when CI is green" therefore requires that Claude have access to CI. When the proof sits in a system the channel isn't connected to, change the condition to one the requester closes personally, such as approving a prepared result.